A podcast-distribution tool has Claude submit shows to directory websites through a browser the tool controls. The developer's code picks out the first tool call in each reply and runs it. The title field gets clicked, yet nothing is ever typed into it.

With the browser use tool (`browser_toolset_20260801`), a model such as `claude-opus-5-6` can put several `tool_use` blocks into one assistant turn. Together they form a batch action, for instance `left_click`, then `type`, then `key`. Code that reads a single block loses the rest of the batch. The fix is to walk all of `response.content`, as in this Python SDK snippet:

```python
calls = [
    block for block in response.content
    if block.type == "tool_use" and block.toolset_name == "browser"
]
```

The list may hold one block or several. Each one is run in the order given, and each gets its own `tool_result`.